**TypeScript SDK and Python SDK (Claude Agent SDK)**

The TypeScript SDK and the Python SDK are the two language versions of the Claude Agent SDK, the library for building agents with Claude Code's tools, agent loop, and context management. Each one has a full API reference, with examples, in the Claude Code docs. They also have separate GitHub repositories, `anthropics/claude-agent-sdk-typescript` and `anthropics/claude-agent-sdk-python`, which hold their changelogs and accept bug reports.